**The `content` array of an assistant turn under preserved thinking**

The `content` array of each Claude API response must be sent back whole, exactly, and in order on models with preserved thinking, such as Claude Opus 5.6 and Claude Sonnet 5.6. That includes thinking blocks whose text is empty. Such a block is complete, because its `signature` field holds Claude's reasoning in encrypted form. Serializers, filters, and stream parsers can break this exact round trip. One kind of turn is handled separately: a turn that holds a `fallback` block has its own rule.